**Q: Permission prompts look like a safety feature to me. Why would Anthropic want fewer of them in Claude Code?**

Anthropic gave two reasons in its October 8, 2025 article. Constantly clicking "approve" slows down development, and it can lead to "approval fatigue", where users might not pay close attention to what they're approving. Anthropic wanted a method that made Claude Code both safer and more effective, and it said it was shifting to sandboxing. A sandbox creates pre-defined boundaries within which Claude can work more freely, instead of asking for permission for each action.